The Whimsical plugin for Claude works with existing content as well as new content. Its Claude marketplace listing says that users can search their Whimsical workspace, read existing boards and docs, make changes, and respond to comments. All four actions are available, in the listing's words, "without leaving your conversation with Claude."